Adding a new skill to a Claude for Legal plugin, or giving it a new required input, calls for a minor bump. Adding behavior calls for the smaller patch bump. Both cases fall under one workflow rule in the `CONTRIBUTING.md` file of anthropics/claude-for-legal, which tells contributors to "Bump the plugin version on a material change."